**The curl step for Claude federation references two `ACTIONS_ID_TOKEN_REQUEST_*` variables. What values am I supposed to define for them in my workflow?**

You don't define them. The GitHub Actions runner exposes `ACTIONS_ID_TOKEN_REQUEST_URL` and `ACTIONS_ID_TOKEN_REQUEST_TOKEN` inside the job. Your part is to grant `id-token: write`, since GitHub issues identity tokens only to jobs that request them, and then run the fetch:

```yaml
- name: Fetch GitHub OIDC token
  run: |
    curl -sS -H "Authorization: Bearer $ACTIONS_ID_TOKEN_REQUEST_TOKEN" \
      "$ACTIONS_ID_TOKEN_REQUEST_URL&audience=https://api.anthropic.com" \
      | jq -r .value > /tmp/gha-jwt
```

The request token goes in the header as a bearer credential, and the audience is appended to the URL as a query parameter. `jq -r .value` extracts the JWT into `/tmp/gha-jwt`. Workload Identity Federation exchanges that JWT for a short-lived Anthropic access token.